The knowledge-wiki quickstart README (anthropics/claude-quickstarts) reports three benchmark results. With the wiki, a small model answered within a point of a larger model that searched the raw documents with no wiki. It did so at about 1/15 of the price per answer. It also scored about 3 points better than it did when searching the documents itself. The README calls the benchmark models only small and larger; separately, it says the notebook's recorded run used the defaults, Claude Haiku 5.5 for the agents that read and Claude Sonnet 5.5 for the lead agent and raw-documents baseline.